Having the remaining instructions in hand does not mean it's time to run them. On Claude Models on Google Cloud (Anthropic managed) and Claude Platform on AWS, the work that follows acceptance of the Enterprise Frontier Safeguards (EFS) terms waits on a confirmation that the organization may offer EFS to its customers. Both that confirmation and the later setup steps come from one place, the company's Anthropic account team.